An engineer maintains services in several languages and asks whether the PHP library's stream-assembling code is tested against different sample data than Anthropic's libraries for other languages. According to `fixtures/README.md` in anthropics/anthropic-sdk-php, the repository of the Anthropic SDK for PHP, the data is the same: the shared accumulator snapshot fixture files are "byte-identical across every Anthropic SDK".

These fixtures are test cases for the streaming accumulator, the code that folds `message_*` and `content_block_*` events into the message that the non-streaming endpoint returns. Each case consists of a captured response, `<case>.txt`, and an expected message, `<case>.json`. By the README's statement, the copy of a case he reads in the PHP repository matches, down to the byte, the copy in any other Anthropic SDK.